**I diffed two successful responses, one billed to a customer and one billed to us. Neither names a payer. Did I miss a parameter?**

You missed nothing. In Linked billing (beta, Claude API), where your app bills requests to a customer's Claude organization, a successful request returns a normal response that doesn't say who paid. Log every request that you send with `bill_to: "user_profile"` yourself. In Python:

```python
client = anthropic.Anthropic()

print("billing request to customer profile uprof_01HV9Z")  # your own log entry
message = client.beta.messages.create(
    model="claude-opus-5-6",
    max_tokens=1024,
    messages=[{"role": "user", "content": "Hello, Claude"}],
    betas=["user-profiles-billing-2026-10-01"],
    user_profile_id="uprof_01HV9Z",
    billing_policy={"type": "billing_policy", "bill_to": "user_profile"},
)
```

The customer's Admin and Billing members can see your app's spend on their Linked platforms page in the Claude Console, but the API response carries no such information.